Two or three weeks is all a small team at League gets to turn an ambitious idea, one that once would have been dismissed for taking too long, into a working prototype ready to show the market. Dan Galperin, CEO of the healthcare software company and a Claude Enterprise customer, told Anthropic that League's entire R&D process now operates this way. The company calls these efforts "bets."